**One tool for drafting, studying, condensing, and more**

Someone might need to draft an email, learn an unfamiliar topic, shorten a long article, work through a program, test an idea against opposing views, convert text into another language, or make sense of a chart image. Anthropic's Claude covers all of these needs. They correspond to its uses for writing, learning, summarizing, coding, debating or brainstorming, translating, and image analysis. Translation quality depends on the languages involved.